**I keep seeing `localhost:8080` in connection with MCP tunnels on Claude Platform. What talks to what there, and how does the reply get back?**

That is the hop from cloudflared, the tunnel connector, to the proxy, Anthropic's routing component. Both run inside your network.

In MCP tunnels (research preview), a request begins at the Anthropic back end, which sends it to the tunnel edge on Cloudflare's network over outer mTLS. The edge carries it to cloudflared across the connection that cloudflared opened earlier on port 7844. cloudflared hands it to the proxy on `localhost:8080`. The proxy terminates inner TLS and routes by hostname to the upstream MCP server.

The response follows the same path in reverse.